The `admin_request_resolved` activity type belongs to the Claude Compliance API feed at `GET /v1/compliance/activities`. It records that a member's request for admin action was approved or dismissed; a request for the Developer role is one example. The activity is recorded even when the decision changed nothing else about the member, so its presence does not by itself show that the member's role or other details changed.

```
GET /v1/compliance/activities?activity_types[]=admin_request_resolved
```